Two founders of a small software firm disagree about how to add text and code generation to their product. One wants to build everything in-house, and the other wants to work with a model provider. GitLab's reasoning gives them a precedent. As GitLab, a platform for software development, deployment and security, began integrating generative AI, it recognized that collaborating with an AI company like Anthropic would be the most effective route. GitLab Principal Engineer Jessie Young explained the choice in Anthropic's customer story: "As a company that specializes in APIs, we wanted to weave AI into various features without reinventing the wheel. Partnering with Anthropic allowed us to access powerful and easy-to-use AI models that could seamlessly integrate with our platform." GitLab uses Anthropic's Claude models for AI features across that platform.